**Partial masking (Zoom plugin, Form Completion Assistant)**

Partial masking is the privacy pattern that shows a co-browsing agent only part of a value, for example the last 4 digits. According to the Form Completion Assistant use case in the partner-built Zoom plugin (Anthropic's knowledge-work-plugins repository), the Zoom Cobrowse SDK does not support it natively, so it requires a custom implementation. The use case suggests it for phone numbers, showing the area code, and for account numbers, and offers this helper:

```javascript
function partialMask(value) {
  return '*'.repeat(value.length - 4) + value.slice(-4);
}
```